**Q: I connected my calendar and email to Claude. That means it's searching the whole company's stuff now, right?**

No. When you connect tools such as calendar and email to Claude individually, it searches only what your own account can access in those tools. Connecting them this way does not widen the search to company-wide sources. If you want to search across your organization's tools in one place, look in Claude's sidebar for a project named "Ask [Your Company Name]". That is a separate project which your admin sets up and connects to company-wide sources.